**Requirements of the Claude Security plugin's GitHub Action**

The Claude Security plugin for Claude Code performs pull request review, a beta feature announced on November 24, 2026, through its own GitHub Action. That Action needs a GitHub-hosted Linux runner on GitHub.com. It also needs model access, which comes from either the Claude API or a third-party provider. Signing in with a Claude subscription is not possible for the Action.